**Q: I posted `@Claude !fast` in our channel's main feed expecting every thread to speed up. They didn't. And where do I turn it off?**

A top-level `!fast` in Claude Tag doesn't cover the threads. It turns on fast mode for the channel's own session, the one Claude works from outside any thread, which some Slack channels have in addition to per-thread sessions. Thread sessions keep their speed, so send `!fast` inside a thread to change that thread.

Claude's confirmation shows up as a reply under your command, but that reply thread is the wrong place to undo it. Post this as a new message at the channel's top level:

```text
@Claude !fast off
```